Web fetch, one of the tools offered on the Claude API, has no usage fee. Your bill reflects standard token costs for whatever fetched content ends up in the conversation context, and nothing more. This sets it apart from the web search tool, where every 1,000 searches cost $10 USD on top of tokens. Fetches still show up in the response as `web_fetch_requests`, but that count is not multiplied by any price.